A QA tester's feature request has been approved in Anthropic's Long-Horizon Coding Agent Demo, and he wants to follow along and then try the result. Progress shows up in Git: the agent's work is tracked through commits pushed to the `agent-runtime` branch, so that branch's history is where he looks while the build is under way. When the agent finishes, the `agent-complete` label is added; it means the agent has completed the issue. A deploy preview workflow then builds the application and deploys it to CloudFront. The CloudFront domain for previews is recorded in the GitHub Actions variable `PREVIEWS_CDN_DOMAIN`, one of the outputs of the CDK deploy.